**To filter repeats of Claude Managed Agents webhooks I key on session ID plus the `webhook-timestamp` header. Duplicates still slip through. Better key?**

Use the top-level `event.id`. The timestamp header is re-stamped on every delivery attempt, so your key changes whenever the same event is sent again. An endpoint can receive one event more than once, and `event.id` stays identical across all of those attempts because it identifies the event rather than the delivery. The `webhook-id` header holds the same value. In a Python Flask handler, with `seen_event_ids` as your store of processed IDs:

```python
event = client.beta.webhooks.unwrap(
    request.get_data(as_text=True),
    headers=dict(request.headers),
)
if event.id in seen_event_ids:
    return "", 204
seen_event_ids.add(event.id)
```

Pass `unwrap()` the raw request body as shown, because re-serialized JSON breaks signature verification.